**Reading current or saved session rows from a mod**

A Claude Code mod (extension code in a plugin) may need the rows of the session now running, or the content of a different saved session in the same project. For the running session it gets rows going back to the latest compaction, with a handle on every one. Reading another saved session is offered in terminal sessions. Both go through `$.session.messages({ id })`, added on November 30, 2026 in version 2.1.333.